**Telling seat assignments from seat removals in the Compliance API**

Removing an organization member's seat produces an activity in the Claude Compliance API feed (`GET /v1/compliance/activities`) whose after-the-change tier is null. Giving a seat to a member who had none produces one whose before-the-change tier is null instead. The before value is stored in `previous_seat_tier` and the after value in `current_seat_tier`, and both belong to the activity type `claude_user_seat_tier_updated`. A removal looks like this in part:

```json
{
  "type": "claude_user_seat_tier_updated",
  "current_seat_tier": null
}
```